Tuning on the same cases you score on is a key pitfall in eval hill-climbing, the iterative improvement of a Claude-powered app against a fixed eval. The `/claude-api hillclimb` workflow treats it as a way of fooling yourself. Gains on the cases that were read while iterating are part of the process, and the workflow does not count them as the result.